**Q: To control which files Claude Code may write, I assumed a permission rule like `Write(path)` was the proper form. Isn't it? I'm now getting a warning when I launch.**

No, and that warning is deliberate. Claude Code 2.1.210 added a startup warning for permission rules written in any of these three forms:

```
Write(path)
NotebookEdit(path)
Glob(path)
```

The changelog says to use one of these instead:

```
Edit(path)
Read(path)
```

Go through your permission rules, find any path rule that starts with `Write`, `NotebookEdit` or `Glob`, and rewrite it as an `Edit(path)` or `Read(path)` rule. The warning appears at startup, which is why you see it as soon as you launch Claude Code.